`Param` in a type name, as in `MessageNewParams` or `ToolUnionParam`, marks an Anthropic Go SDK type designed only for outgoing requests. These types marshal to JSON correctly, but round-trip deserialization is not fully supported. Unmarshaling JSON into one and marshaling it again can lose values with no error. Losses include keys the struct doesn't define, unknown variants of most unions, and explicit nulls on fields that aren't a `param.Opt[T]` (the type of most optional primitives).

```go
var params anthropic.MessageNewParams
err := params.UnmarshalJSON(stored) // err can be nil
again, _ := json.Marshal(params)    // can lack values from stored
```